**What does a Claude skill physically consist of, and where do I put it?**

A skill is a folder with a SKILL.md file in it, according to Anthropic's AI-native SDLC playbook. The frontmatter, the header block at the top of the file, says when the skill triggers, and the body says what to do. One home for it is the repo, at `.claude/skills/<name>/`, so that it ships with the code. The other option is distributing it organization-wide through a plugin. The playbook's example lives at `.claude/skills/secure-api-review/SKILL.md` and opens with this frontmatter:

```
---
name: secure-api-review
description: Apply the API security standard. Use whenever creating or
  modifying an external-facing endpoint, reviewing API code, or
  generating an OpenAPI spec.
---
```